**We chop contracts into small chunks for Claude Sonnet 5.5 because a colleague said big prompts cost more per token. True?**

Not on Claude Sonnet 5.5. Claude 4.6 and later models, along with Claude Mythos Preview, bill their entire 1M token context window (the text a single request can hold) at standard rates. A 900k-token request pays the same per-token price as a 9k-token one. At Claude Sonnet 5.5's base input price of $2 per million tokens, an 800k-token prompt costs $1.60 in uncached input.

Discounts carry over too: prompt caching and Batch API savings apply at their standard rates across the whole window, with the cache read price depending on the model. The exception is Claude Haiku 5.5, which charges higher prices for prompts over 100,000 tokens.